"Default teammate model" was a setting in Claude Code's `/config` until version 2.1.234 (August 17, 2026) removed it. After the removal, the teammates in an agent team began running on the same model as the team's leader. There is one exception: when the spawn that creates a teammate names a model, the teammate uses that named model.